**Requiring approval on one server's read-only tools**

An administrator may need prompts for a few read-only MCP tools, or for a single server, without changing other servers. The result holds even in Auto mode, and it affects scheduling: no approval carries over to later runs of a scheduled task, so every run calling such a tool stops until the user responds. Because Claude Desktop on 3P runs some read-only tools unprompted from version 20.3155.0, the edit goes in ahead of the device update. It assigns `"ask"` to the tool's name, or to `"*"` for the whole server, in the entry's `toolPolicy`:

```json
"toolPolicy": { "*": "ask" }
```